To give an autonomous coding agent a full application to build for the AWS re:Invent 2025 demo, Anthropic wrote out a JIRA-like project management tool page by page. Sprint planning, a roadmap, a reports dashboard, project settings, global search, user profile settings and a reference of keyboard shortcuts all appear among its interfaces. The application is called Canopy, and its specification is the file `prompts/canopy/BUILD_PLAN.md` in anthropics/riv2025-long-horizon-coding-agent-demo, a GitHub repository that has since been archived and receives no further updates.